# Glossary: Five Terms Used to Compare Claude Models

**Adaptive thinking.** A mode in which the Claude model decides how much to think, steered by effort. Claude Fable 5.2, Claude Opus 5.6 and Claude Sonnet 5.6 always have it on, and Claude Haiku 5.5 supports it too. Extended thinking is the manual mode of earlier models, set with `thinking.type` "enabled" and `budget_tokens`. That mode is deprecated on Claude Opus 4.6 and Claude Sonnet 4.6, and later models do not accept it.

**Comparative latency.** A ranking within the current lineup: Claude Haiku 5.5 is Fastest, Claude Sonnet 5.6 is Fast, and Claude Opus 5.6 and Claude Fable 5.2 are Moderate. Prompt length, output length and thinking effort determine the actual latency.

**Context window.** All four of these models hold 1M tokens. With the current tokenizer, which arrived with Claude Opus 4.7, that is roughly 555k words or 2.5M Unicode characters. Models before it fit about 750k words in 1M tokens, and 200k tokens is roughly 150k words.

**Knowledge cutoffs.** The reliable knowledge cutoff is the date through which a model's knowledge is most extensive and reliable. The training data cutoff describes the broader range of data used. Both fall in October 2026 for Claude Opus 5.6 and Claude Sonnet 5.6, and in June 2026 for Claude Fable 5.2 and Claude Haiku 5.5.

**Pinned snapshot.** Each Claude model ID is one, including dateless IDs such as `claude-opus-5-6`, used from the 4.6 generation on. The Claude API alias of such a model repeats its ID. Before the 4.6 generation, an alias is a convenience pointer that resolves to the dated ID.